Institutional knowledge is scattered among people, documents and systems, and some tasks need the full breadth of what an organization knows. Rakuten's Yusuke Kaji, General Manager of AI for Business, told Anthropic while discussing Claude Managed Agents that such tasks open up when an insight gained by a single agent reaches the whole system. He argued that individual learning then turns at once into organizational learning, so that the organization itself learns. The mechanism he credited was agent memory retained at scale.